The string `"claude_file_deleted"` is how the Claude API's Compliance API confirms that a file was deleted. It is a constant and also the default, so it reads the same whichever file was removed. It arrives in the `type` field of the response to `DELETE /v1/compliance/apps/chats/files/{claude_file_id}`, the irreversible Delete file operation. That field is marked optional in the response.